Eight engineers at a small fintech startup each protect their Claude Code sessions differently. One uses a hand-built Docker image, another a virtual machine, and a few use nothing. The engineering manager keeps a wiki page of setup steps that nobody follows the same way.

To standardize a sandboxed Claude Code environment across a team, the manager should start with the preconfigured dev container and copy it into the team's repository. The environment definition then travels with the code instead of living on a wiki.

A dev container isolates the full development environment and places the whole Claude Code process inside the boundary, so file tools, MCP servers, and hooks are restricted along with shell commands. It requires Docker and takes medium setup effort. Making isolation mandatory for every developer in an organization is a separate enforcement step.